# Glossary: the building blocks of Claude Managed Agents

Claude Managed Agents, which has its own section in the Claude Console, gives developers eight building blocks. Together they deliver a fully managed, stateful agent experience.

**Agents.** Definitions with specific tools, personas and capabilities.

**Sessions.** Individual runs that you fire off from your own application. Your back end creates a session, and the session points to an environment that you configured. A GitHub repository can be mounted into the session's container so that Claude can work on the codebase.

**Environments.** Sandboxes with the right packages and network controls. An environment for website performance work might have Lighthouse and Puppeteer pre-installed.

**Tools.** This block includes custom tools that live on your back end. One use is incident response: a custom tool receives an alert payload from your monitoring stack and passes it into a new session as a tool result.

**MCP.** Connections to services like Slack and Asana.

**Memory.** A store that the agent reads before starting and writes to when done.

**Outcomes.** Rubrics and graders that define and check what done looks like.

**Multi-agent coordination.** Coordinators delegating to specialists.

## How the terms relate

Several of these terms are easy to confuse. An agent is a definition, while a session is a single run. An environment is the sandbox configuration that a session points to, and you prepare it with what the task needs. A rubric states the criteria for finished work, and a grader checks the output against those criteria.